Whether a Claude Managed Agents agent's web_fetch calls are auto-approved or need confirmation can be set in Terraform. The Anthropic Terraform provider's `anthropic_beta_agent` resource offers three optional attributes for this purpose, named `always_allow`, `always_ask` and `auto`, and none of them has nested fields listed in the schema. All three belong to the web_fetch tool's permission policy, whose full path is `tools.agent_toolset_20260401.configs.web_fetch.permission_policy`. This fragment of a `web_fetch` config uses the first of them:

```terraform
permission_policy = { always_allow = {} }
```